A marketing analyst has an MCP server connected to Claude Code. Midway through a task the server needs broader access than she first granted. On another occasion a server sent her to a web page, and Claude's tool call carried on before she had finished there.

Claude Code 2.1.288, released on October 2, 2026, covered both moments. It added a re-authenticate prompt that appears when an MCP server asks for more OAuth scope, meaning wider permissions, during a tool call. She responds to that prompt to authenticate again.

The release also changed URL prompts, in which an MCP server directs the user to a link, for example to sign in. For servers that can't report when the user is done, the prompt waited for "I'm done, continue" before the tool call continued. She finishes in the browser first, then returns to Claude Code and chooses "I'm done, continue".